A team lead at a design agency expected requests made in fast mode to cost more on the spend report from the company's Claude apps gateway. After the administrator entered contracted rates for the model, fast and standard requests showed the same per-token price, and he suspected a bug.

This is how `pricing.overrides` works in `gateway.yaml`. An override row sets the rates for one model on one upstream, and those rates also replace the higher fast mode rate. Fast and standard requests for that model on that upstream therefore meter at the same rates.

Web search is treated differently. Override rows don't change it: web-search requests stay at the $0.01 list price, multiplied by the `multiplier` in the `pricing` block, which defaults to `1`.